"Tool use with the Messages API", a Claude Academy course, addresses the problems that show up after basic tool use is working. Examples include Claude picking the wrong tool, the developer's backend rejecting a call, a spinner freezing, and input tokens growing with every tool result. The eight main lessons fix one problem at a time, in order, so that learners finish knowing which fix fits which problem and can apply it to their own tools afterwards.